**`Skills.List` and `Skills.Delete` (Anthropic Go SDK, beta)**

`client.Beta.Skills.List` calls GET /v1/skills and returns a cursor page of skills, typed `*pagination.PageCursor[anthropic.BetaSkill]`; after the context it takes `anthropic.BetaSkillListParams`. `client.Beta.Skills.Delete` calls DELETE /v1/skills/{skill_id} for the skill whose ID you pass and returns `*anthropic.BetaDeletedSkill`. Both sit in the beta namespace of the Anthropic Go SDK.

```go
client.Beta.Skills.List(ctx context.Context, params anthropic.BetaSkillListParams) (*pagination.PageCursor[anthropic.BetaSkill], error)
client.Beta.Skills.Delete(ctx context.Context, skillID string, body anthropic.BetaSkillDeleteParams) (*anthropic.BetaDeletedSkill, error)
```